**Pre-filled, fully capable, fully logged**

One click in the chat of the Claude Agent SDK email-agent demo is enough to run code whose parameters were all supplied in advance. That code can work with email, use AI and call external APIs, and each run is tracked so that it can be audited or debugged later. These behaviors correspond to three core principles of the demo's Actions: One-Click Execution, Full Capabilities and Fully Logged.